**Which variables does the Claude Enterprise MCP tunnel Compose stack read from `.env`? We mirror images into a private registry, if that matters.**

There are four: the tunnel's ID, its domain, the proxy image (`tunnel-gateway`) and the tunnel client image (`tunnel-client`).

```bash
TUNNEL_ID=tnl_01...
TUNNEL_DOMAIN=abc123.tunnel.anthropic.com
PROXY_IMAGE=us-docker.pkg.dev/anthropic-public-registry/images/tunnel-gateway@<gateway-digest>
TUNNEL_CLIENT_IMAGE=us-docker.pkg.dev/anthropic-public-registry/images/tunnel-client@<client-digest>
```

The mirror does matter. If you copied the release to a private registry, put your copies' addresses in `PROXY_IMAGE` and `TUNNEL_CLIENT_IMAGE` in place of the public ones. The ID and domain come from the Owner who created the tunnel in claude.ai, and the values above are examples to replace. When you deploy another install of a tunnel that already exists, keep the same `TUNNEL_ID` and `TUNNEL_DOMAIN`.